Checking a user's audio or video specifically and checking the network comprehensively are separate steps in a Zoom Probe SDK preflight. The probe-sdk skill in the partner-built Zoom plugin for Claude places the targeted media checks first and the network diagnostic after them, with network stats streamed to the UI. The names to use are these:

```text
Targeted audio diagnostic:         diagnoseAudio
Targeted video diagnostic:         diagnoseVideo
Comprehensive network diagnostic:  startToDiagnose
```